**Q: A colleague told me to build our Claude Code "what blocked this tool call" dashboard on `safety_event`. Is that reliable across the fleet?**

Only for part of it. The `safety_event` OpenTelemetry event applies only to a session on Claude Code v2.1.307 through v2.1.311 that still sends it, and even there some calls have no safety event.

Where it exists, it shows which check refused a tool call or required a permission prompt. The `category` attribute names the check, such as `"managed_policy"`, `"permission_rule"`, `"hook"`, or `"auto_mode_block"`, and `decision` is `"reject"` for a call that didn't run. The other key attributes are `reason_code`, `rule_source`, `tool_name`, and `tool_use_id`. For allow and deny outcomes and their source, there is also the `tool_decision` event.